**Q: What do I actually get at the end when the buyer-list skill from Anthropic's Investment Banking plugin finishes? I need to know what I can hand to my MD.**

A: You get two deliverables. The buyer-list skill in anthropics/financial-services produces an Excel workbook with a strategic buyers tab and a financial sponsors tab, each sorted by tier. The workbook also contains contact mapping for Tier 1, the buyers to be contacted first, and summary statistics showing total buyers by tier and by type. The second deliverable is a one-page buyer universe summary intended for the engagement letter or pitch.